The `pdf` skill is a file at `research-agent/.claude/skills/pdf/SKILL.md` in Anthropic's GitHub repository anthropics/claude-agent-sdk-demos, inside the research-agent demo. Its front matter calls it a "Comprehensive PDF manipulation toolkit for extracting text and tables, creating new PDFs, merging/splitting documents, and handling forms." The license is proprietary, and LICENSE.txt has the complete terms.

```yaml
name: pdf
description: Comprehensive PDF manipulation toolkit for extracting text and tables, creating new PDFs, merging/splitting documents, and handling forms. When Claude needs to fill in a PDF form or programmatically process, generate, or analyze PDF documents at scale.
license: Proprietary. LICENSE.txt has complete terms
```